Managed configuration changes can stop work in a Claude Desktop SSH remote session. When Claude Desktop launches and reaches the host, it can end a Claude Code engine that started before any of these changes:

* Turning off telemetry, traces, or a category of content capture
* Changing the inference provider, the provider's address, or `otlpEndpoint`
* Removing a host from `allowedEgressHosts`, or blocking more in `disabledBuiltinTools`

Ending the engine cuts short a running turn and its commands.